Marcus, a mobile developer, has been retyping his stack, coding conventions and project names at the start of every Claude conversation, copying them from notes that his old AI assistant had learned long ago.

Claude's memory import replaces that routine with three steps. First, Marcus exports his memory from the current AI service by running a prompt there; Claude recommends one written to gather all of his context in a single chat. Second, he opens Claude's built-in import flow, which in the new memory experience is at Settings > Your Claude (Settings > Memory in the older Settings layout) under "Import." Third, he pastes the exported text into the text box and submits it with "Add to memory."

Imports work on the web and Claude Desktop for Free, Pro, Max, Ultra, Team, and Enterprise plans, apart from Enterprise organizations on legacy memory. The feature is experimental and may miss items.